**Do we need approval for the extra profile too?**

*Anthropic approved a user profile for our entire application a while back. Going through Enterprise Frontier Safeguards setup produced another one. I'm drafting an approval request for it now, but is that needed?*

You can set that draft aside. The whole-application path for Enterprise Frontier Safeguards (EFS) on Claude Platform needs one user profile that is approved for your whole application, and you already have it. Keep using the approved profile even though setup created another.

In practice, the ID in your `anthropic-user-profile-id` header stays as it is. Continue to send it on every request through the workspace with EFS on, and only with the key and bucket that you hold.